A game studio calls Claude from three places: a quest generator on the Anthropic SDK, an older dialogue service that still uses the OpenAI SDK, and a build script that makes plain HTTP calls. After a developer added tracing to the Anthropic SDK code, only the quest generator showed up in monitoring.

This follows from how coverage works in OpenTelemetry tracing on Claude Platform. SDK tracing reaches only clients that use the Anthropic SDK. API tracing reaches any client that calls the Claude API, the OpenAI SDK included, so it brings in the dialogue service and the script. To enable it, a person with Admin permission adds a destination through the Claude Console or the Admin API. The studio can run both kinds together, which also covers any client. API tracing is available on the Claude API, Claude Platform on AWS, and Claude Models on Google Cloud (Anthropic managed).